A new engineer at a travel-booking company inherits an itinerary agent. He wants to reuse the credentials a colleague stored, and he hopes to copy one API key out for a local test.

The credentials are in a vault, the credential store of Claude Managed Agents. Vaults are workspace-scoped. Anyone with a developer or higher role in the API workspace can create vaults, read them, and attach them to sessions. With a developer role in the same workspace, he can attach his colleague's vault by setting `vault_ids` when he creates a session.

Copying the key out will not work. Secrets are write-only, so reading a vault returns metadata only and never the secret values. For a local test he has to get the key from somewhere other than the vault. His colleague should likewise expect that any developer in the workspace can attach that vault.